# Questions and Answers on Prevention and Containment for AI Agents

The answers below reflect Anthropic's guide "Zero Trust for AI Agents".

**Can an older security technique help against prompt injection?**
Yes. The guide counts attack surface reduction, a traditional technique, as one of the most effective mitigations. The idea is to limit who or what can interact with the agentic system. When interaction can be confined to trusted personnel and resources, a malicious actor has far less ability to hijack the system.

**What detects manipulation attempts in prompts and responses?**
Constitutional classifiers supply an additional detection layer. They are AI-based systems that scan both prompts and responses for such attempts. In testing, Anthropic's approach blocked 95% of jailbreak attempts, the guide states, and over-refusal rates rose only minimally.

**Why do tools get a phase of their own?**
Phase 5 of the guide's implementation workflow secures tool access, which it describes as one of the highest-risk surfaces in agentic deployments. Without proper controls on tool capabilities, a single compromised agent can do widespread damage. The phase answers with tool allow-listing, capability restrictions, parameter validation, sandbox execution and approval escalation.

**What does the recommended sandbox look like?**
Tools run in container sandboxes, microVMs or both. Network access is restricted, file system mounts are limited and syscalls are filtered, which provides containment when tools behave unexpectedly.

**How is resource exhaustion handled?**
Rate limiting and spending controls address it. The guide also advises circuit breakers, where possible, that stop tool execution once usage passes defined thresholds. Deployments that use attribute-based access control (ABAC) can trip the breaker when usage departs from approved baselines.

**Are rate limits enough to stop an attacker?**
No. The guide treats them as friction that buys time, and warns that a determined agentic attacker will not be stopped by them.